**I've been pasting the earlier discussion into my message every time I ask Claude Tag something, because I figured it only sees the message that mentions it. Is that necessary?**

No, you can stop copying it over. Claude Tag reads the whole thread it is asked in, so anything said earlier in that thread is already available to it. If a colleague described a customer group a few replies up, you can ask Claude to chart that group from the data warehouse by pointing back to it, without describing it a second time. A new message posted in the channel is different: it starts a fresh conversation and needs the details spelled out.